`ElicitRequestURLParams` is the parameter type for a URL-mode `elicitation/create` request, by which a Model Context Protocol (MCP) server elicits information from the user via a URL in the client. The 2026-07-28 specification makes all three of its fields required. `mode` must be `"url"`, `message` explains to the user why the interaction is needed, and `url` is the address the user should navigate to. Form mode lets a server omit `mode`; URL mode does not.

```ts
interface ElicitRequestURLParams {
  mode: "url";
  message: string;
  url: string;
}
```